**One of our users has a Claude account through her employer and says she can never finish signing in to our app with Claude. Is it possible for an account to be unable to do this at all?**

Yes. With signing in with Claude, a Beta Service, some people can't approve any sign-in request. One example is a person who belongs only to Claude Enterprise organizations, where one of those organizations has verified their email domain. Both conditions are part of that example, and your user's account might match it.

On your side, `access_denied` on the redirect means the person either declined or can't approve the request. Tell the person that the sign-in didn't complete and offer another way to log in.